**Q: Kind of a basic one, sorry! If Anthropic ships something experimental on Claude Platform, how do I get to try it before it's part of the normal API?**

You use a beta header. On Claude Platform, beta headers give you access to experimental features and new model capabilities before they become part of the standard API.

Cloud sandboxes in Claude Managed Agents make a handy example. They are the isolated Linux containers where an agent's session runs, and they are in beta on every model. To use them, the required beta header is `managed-agents-2026-04-01`. That beta status holds on the Claude API, on Claude Platform on AWS, and on Claude Models on Google Cloud (Anthropic managed).